Execution in a Python manual streaming tool loop works from the finished message, not from the fragments printed along the way. That message's `content` holds one `tool_use` block per call, giving the identifier to answer (`block.id`), the tool to run (`block.name`) and the parsed arguments (`block.input`), which must be validated first. To obtain it from the Claude API stream, finish iterating the events and, before leaving the `with` block, call `stream.get_final_message()`.

```python
with client.messages.stream(model="claude-opus-5-6", max_tokens=64000,
                            tools=tools, messages=messages) as stream:
    for event in stream:
        if event.type == "input_json":
            print(event.partial_json, end="", flush=True)
    response = stream.get_final_message()

for block in response.content:
    if block.type == "tool_use":
        print(block.id, block.name, block.input)
```